A Claude Opus 5 request that works without thinking at `MEDIUM` effort will start returning a 400 if its effort is raised to `XHIGH` or `MAX`. Claude Opus 5 thinks by default and allows thinking to be turned off, but `HIGH` is the top effort level at which the Claude API permits that. In Java the conflict is between two settings: the `OutputConfig.Effort` value passed through `.outputConfig(...)` and `ThinkingConfigDisabled`, the class that turns thinking off.